A general counsel budgeting for a possible lawsuit asks whether a first-pass assessment from Claude could spare the cost of polling consumers about brand confusion, hiring someone to calculate losses, or working out what a patent's wording covers. The infringement-triage skill in the ip-legal plugin of Anthropic's claude-for-legal repository answers no on all three. It states that it does not substitute for survey evidence, damages experts or claim construction.

The skill's job is narrower. It lists the factors cutting each way across trademark, copyright, patent or trade secret, and never concludes. Its memo template includes a recommended next step for fact development needed before a decision, with access logs, prosecution history, market studies and survey evidence as examples. A triage can point the general counsel toward a survey, but it does not replace one.